**I assumed Playbook deviation board and Tabular review in Claude for Legal were basically the same contract tool. Aren't they?**

No, these two artifacts in Anthropic's Claude for Legal gallery do different jobs. Playbook deviation board measures contracts against your company's standard terms. It flags each clause that differs and sends it to the person who approves exceptions.

Tabular review is for pulling terms out of a set of contracts. It builds a table showing the terms you ask about, such as severance or non-competes, with links to the exact language. The first checks for departures from a standard and routes them for approval, while the second lays out chosen terms across many contracts.